In-app Google sign-in lets users of Claude Desktop on 3P with Google Cloud's Agent Platform (formerly Vertex AI) sign in with their Google account inside the app. To sign out, a user revokes the app on the third-party connections page of their Google Account, at https://myaccount.google.com/connections. The app detects the revoked token and shows a **Sign in again** prompt.